A finance director at a logistics company suspects that part of the sales team's Claude spending goes to chats that lead nowhere or have nothing to do with work. She wants a figure for next quarter's budget discussion.

A smart report gives her that figure. Smart reports, available on Claude Enterprise plans once an Owner or Primary Owner turns them on, analyze a sample of a team's transcripts. The Inefficiencies section counts sessions that produced nothing usable and sessions that were personal or off-topic, along with their cost at list price.

She will see only an aggregate count and cost there. Inefficiencies has no summaries and no drilldown, so she can't open those sessions from it. Smart reports are meant for understanding adoption and planning investment in Claude, and should not be used to evaluate individual performance or make employment decisions.